**Q: New to Claude Tag. Where would I add it for status updates and sales handoffs, and what should I connect?**

Anthropic's Claude Tag guide for startups has an example setup for reporting and handoffs. With Claude Tag, you add Claude to Slack channels and give it connectors to your tools. The example channels are #sales-pipeline, #customer-handoffs, #standup-summary and #qbr-prep. The listed connectors are Notion, Google Drive, Gong, Salesforce and Gainsight. For threads and routines, the guide names three: an end-of-day status draft, a pre-QBR brief prepared ahead of a quarterly business review, and a deal handoff.